`autoMode` is a JSON block that an organization on Claude for Teams or Claude for Enterprise can deliver through Claude Code server-managed settings. It configures the auto mode classifier so that the classifier knows which repos, buckets and domains the organization trusts. The entries affect what the classifier blocks. Important warnings apply to the `environment`, `allow`, `soft_deny` and `hard_deny` fields, and they are given in the Configure auto mode guide.